Inside the config of a sports-statistics chatbot lives a table with one row per model pair and one column per hosting platform. The bot is sold on the Claude API, Amazon Bedrock and Microsoft Foundry, and someone fills each cell with a guess about whether earlier reasoning survives a change of model there.

The platform columns can collapse into one. Model switches work the same way on every platform: when one Claude model reads another's `thinking` blocks (the reasoning replayed from earlier turns), it does so on each platform that offers both models, Amazon Bedrock and Microsoft Foundry included. Claude Fable 5.1 reading Claude Opus 5's blocks is a single row with a single answer.

Two conditions stay in the table. The platform has to offer both models of the pair, and the account rules of preserved thinking still apply.